Moving at least one workflow past chat is, by Anthropic's account, what nonprofit teams getting outsized value from Claude have done. The related question of why work in chat doesn't compound is one that Anthropic set out to answer in a webinar for nonprofits. That webinar, which treats Projects, Skills and Connectors as the steps after chat, is called "Claude for Nonprofits: Moving Your Workflow Beyond Chat".